# Skills in the Zoom Contact Center API

The Zoom plugin, a Claude plugin kept at `partner-built/zoom-plugin` in Anthropic's knowledge-work-plugins GitHub repository, includes an endpoint inventory for the Zoom Contact Center API. Its methods and paths are generated from the official Zoom API Hub OpenAPI document, and every path is relative to the base URL `https://api.zoom.us/v2`. Endpoints are grouped under tags: Skills has 11 operations, SMS has 1, Teams 14, Users 22 and Variables 13. Each endpoint also carries an operation ID, the name given here in parentheses.

The skill collection is at `/contact_center/skills`. GET on that path lists skills (`listSkills`) and POST creates one (`skillCreate`). One existing skill is addressed as `/contact_center/skills/{skillId}`, where GET reads it (`getSkill`), PATCH updates it (`skillNameUpdate`) and DELETE removes it (`skillDelete`).

Skill categories repeat this five-operation shape one level down. GET and POST on `/contact_center/skills/categories` list and create categories (`listSkillCategory`, `SkillCategoryCreate`). GET, PATCH and DELETE on `/contact_center/skills/categories/{skillCategoryId}` read, update and delete one (`getSkillCategory`, `SkillCategoryUpdate`, `SkillCategoryDelete`).

The link between skills and users can be read from both sides. Starting from a skill, GET `/contact_center/skills/{skillId}/users` lists the users who have it (`listSkillUsers`); this is the eleventh operation of the Skills tag. Starting from a user, GET `/contact_center/users/{userId}/skills` lists that user's skills (`ListAUserSkills`). The operations that change the link sit on the user side, under the Users tag: POST `/contact_center/users/{userId}/skills` assigns skills (`assignSkills`), and DELETE `/contact_center/users/{userId}/skills/{skillId}` unassigns one (`deleteASkill`).